An investor relations officer follows what peer companies present to investors, and she would like an overview of their events and a short account of each one. The Quartr plugin in the Claude marketplace lists four tools with "event" in the name:

```
list_events
get_event
list_event_types
get_event_summary
```

Their names line up with her tasks. For an overview there is `list_events`, and for one particular event there is `get_event`. The tool `list_event_types` refers to the kinds of events, and `get_event_summary` refers to the short account she wants. Event summaries are among the materials that Quartr's listing says it provides from public companies across 65+ markets, alongside live and historical earnings calls.